Which operation is being requested, and from which toolset? For `computer_toolset_20260801` and `browser_toolset_20260801` in the Claude Messages API, neither answer is found in `input`, which carries just the member tool's parameters and has no `action` field. The operation is the `tool_use` block's `name`. The toolset appears as `computer` or `browser` in a separate field that member results echo and other tools' results do not: `toolset_name`.